**`server_tool_use` with `name: "advisor"`**

A `server_tool_use` block with `name: "advisor"` is how an executor model calls the advisor tool (beta) in the Claude Messages API. The executor is the model doing the task, and the advisor is the higher-intelligence model that guides it. Once the tool is in the `tools` array, the executor determines when to call it, as with any other tool. The block's `input` is empty, because the executor only signals the timing and the server supplies the context.